When a judge model writes its verdict in XML and its reasoning names other tags in passing, those unclosed tags end up inside the text being parsed. Claude 3.5 Sonnet produced such a verdict while grading an answer about prompt engineering: its `<explanation>` referred to `<examples>`, `<thinking>` and `<answer>` tags and never closed them. Evaluation carried on with the following question, but the log of the recorded end-to-end run in Anthropic's Claude Cookbook retrieval augmented generation (RAG) guide, published July 2024, shows `ERROR:root:XML parsing error: mismatched tag` for that response.